A two-person studio has released a hiking app, and Jonas handles its promotion. He wants the app to appear when iPhone users search for trail maps, and he wants to stop paying for searches that have nothing to do with hiking.

In the OG Ads Manager plugin, listed in the Claude marketplace, the `apple-ads` component fits this job. It covers Apple Ads, formerly called Apple Search Ads, with Opus Growth. According to the listing, its scope includes ad accounts, App Store and Apple Maps campaigns, ad groups, keywords and negative keywords, and ads and creatives.

Jonas can work on an App Store campaign, add keywords for the searches he wants and add negative keywords for those he wants to exclude. Each is a change to an ad account, so OG Ads Manager returns a preview first and applies it only after he confirms.